**Q: In my C# app, Claude declined a streamed request, yet `thread.LastMessage` contains the answer to the earlier question. Bug?**

That's expected behavior for the C# SDK's helper for message threads (beta header `message-threads-2026-08-12`). You stream a turn with `thread.SendStreaming(...)`, and the finished response is normally available in `thread.LastMessage`. A refusal is the exception: the property keeps the previous turn's response, and on a first turn it holds nothing. To catch the refusal, look for `stop_reason: "refusal"` in the stream's events while you read them.

A second C# detail matters here too. Calling `thread.SendStreaming(...)` doesn't send anything yet. The request goes out once your code begins reading the stream, for example in an `await foreach` loop.